The `web_search_tool_result` block, which carries web search results in a Claude Messages API stream, consisted of only two events in an example `claude-opus-5-6` response. Its `content_block_start` event already contained the results array, and `content_block_stop` came next. No `content_block_delta` event appeared between them. The results are abbreviated here:

```sse
event: content_block_start
data: {"type":"content_block_start","index":2,"content_block":{"type":"web_search_tool_result","tool_use_id":"srvtoolu_014hJH82Qum7Td6UV8gDXThB","content":[...]}}

event: content_block_stop
data: {"type":"content_block_stop","index":2}
```